Acceptance of spec changes by the Core Maintainers is only one of four marks of success for the Model Context Protocol (MCP) effort on Server Cards. The other three are availability of SDK implementations, implementation by real-world servers with reach, and implementation by real-world clients with reach. Together they form the success criteria of the MCP Server Card Working Group.